**Q: The end user typed a follow-up while my tools were running. If I include it in the message that carries the tool outputs to Claude, where does it go?**

Place it last. In the user message that answers Claude's `tool_use` blocks (its tool requests) on the Claude API, every `tool_result` block comes before any text content:

```json
{
  "role": "user",
  "content": [
    {"type": "tool_result", "tool_use_id": "toolu_01", "content": "San Francisco: 68°F, partly cloudy"},
    {"type": "tool_result", "tool_use_id": "toolu_02", "content": "New York: 45°F, clear skies"},
    {"type": "text", "text": "Which city is warmer?"}
  ]
}
```

This ordering is one of two formatting rules that keep parallel tool use, meaning several tool calls in one response, working. The second rule is that all results from the turn travel in one user message.